If a vulnerability scanning project in Claude Security (beta, Enterprise plans) still belongs to a person who was removed from the organization, check whether the project is paused. Ownership of a paused project stays with the removed person until one of two things happens. Either scanning on the project resumes, or the project is transferred by someone who holds the permission named "Manage all projects".